**Q: Fallback order in Clinical Trial Forecast when a prompt says "clinical_trials MCP" or "pubmed MCP"?**

The Clinical Trial Forecast skill in Anthropic's anthropics/life-sciences repository gives three options for each name.

For "clinical_trials MCP" or "clinical_trials connector":
1. An allowed registry connector, whose tool names may differ.
2. Otherwise the registry's API v2 through `web_fetch`, if allowed.
3. Otherwise the run's records, either from its files or built from web search.

For "pubmed MCP" or "pubmed connector":
1. An allowed literature connector.
2. Otherwise `web_search` or `web_fetch` of PubMed and journal pages, if allowed.
3. Otherwise the attached documents.